**`AGENTS.md` in Claude Code**

`AGENTS.md` contains project instructions that you write for AI coding agents. The file can be located in the project root, inside `.claude/`, or in any directory. Claude Code can load `AGENTS.md` in place of a `CLAUDE.md`, which is Claude Code's own file for project conventions, common commands, and architectural context.